Two requests cover metadata lookup when a Model Context Protocol (MCP) client deals with an authorization server whose issuer is just `https://auth.example.com`. Step one is `https://auth.example.com/.well-known/oauth-authorization-server`, which follows OAuth 2.0 Authorization Server Metadata. Step two is `https://auth.example.com/.well-known/openid-configuration`, which follows OpenID Connect Discovery 1.0. Version 2026-07-28 of the MCP specification makes trying these endpoints a MUST for issuer URLs without path components, while issuers that do have a path use a separate list of three endpoints.